**Monitor watch deadlines in Claude Code**

The Monitor tool in Claude Code puts a deadline on every background watch that Claude starts. The default is 5 minutes and the maximum is 30 minutes. In a non-interactive run given a single prompt with `-p`, the maximum is 10 minutes. The watch ends at the deadline, and Claude gets one notice so that it can start the watch again if it's still needed.